Nadia manages billing for a translation agency and wants its Claude API balance refilled without her help while she is on leave. The balance happens to be low today.

Auto-reload in the Claude Console buys credits automatically when the balance falls below a chosen threshold. To set it up:

1. On the Billing page, in the Credit balance section, click "Set up auto-reload" ("Manage auto-reload" if it is already on).
2. In "When credit balance reaches," enter the balance that triggers a purchase.
3. In "Bring credit balance back up to," enter the target.
4. Click "Turn on," or "Update" for existing settings.

If the balance is already at or below her minimum, the button reads "Turn on and purchase" or "Update and purchase." Clicking it charges the agency right away to reach the target, plus applicable taxes.